# Owner's checklist before enforcing Inference hooks

Work through these items before letting your AI security server block live traffic. Inference hooks send governed requests to that server for an allow or deny verdict.

- [ ] **Confirm eligibility.** The feature exists only for Claude Enterprise organizations. You need the `organization:manage` permission in claude.ai, which belongs to the Owner and Primary owner roles and to no others.
- [ ] **Configure the endpoint.** Anthropic delivers the conversation transcript to it as an HTTPS `POST`.
- [ ] **Generate the signing secret.** Once your organization has generated it, each request is signed according to the Standard Webhooks specification, and your server can verify that Anthropic sent it.
- [ ] **Decide on tool calls.** With **Validate tool calls** on, the `tool_call` event fires whenever Claude's response contains tool calls, before any of them runs, and one verdict applies to the whole set. Keep **Check prompts and tool calls** on, as it is by default, because the event needs it as well.
- [ ] **Pick failure handling.** This setting governs what happens when the server can't be reached, returns an error or misses the timeout. One choice blocks the request, and the other lets it continue without inspection.
- [ ] **Consider shadow mode first.** It lets you observe verdicts on live traffic without acting on them, so nobody has to be blocked on day one.
- [ ] **Set a rollout percentage.** It limits inspection to the fraction of requests that you choose.
- [ ] **Review exclusions.** An exclusion applies only to a member who meets two conditions: the member is set to **Custom roles** and is assigned one of the roles you chose. Anyone missing either condition is not exempt.